Reading Claude Academy enrollment records without anyone signed in is possible for the systems of an eligible Claude Enterprise organization because of the credential they use. That credential has no expiry and no tie to an individual person. It is an Admin API key carrying the `read:academy` permission, which is used to read records from `GET /v1/organizations/academy/enrollments`.